A team may prefer to exempt only part of Anthropic's AWS account from its resource control policy (RCP) when connecting an S3 bucket for Enterprise Frontier Safeguards customer-owned storage (beta). That tighter approach should suffice, but so far the only form Anthropic has seen pass the Claude Console's **Test setup** is the broad one. The broad form covers all principals in the account, across all actions and resources in the Deny statement. It is the line `"aws:PrincipalAccount": "804820989669"` under the `StringNotEqualsIfExists` condition.